The /draft-response skill in Anthropic's customer-support plugin has a research step in which Claude gathers background from whatever is available. Kinds of tool are named by placeholders that begin with `~~`. From `~~email` Claude looks for previous correspondence, commitments or timelines already shared, and the tone of the thread. From `~~chat` it looks for internal discussions, guidance from product, engineering or leadership, and how similar situations were handled. From `~~knowledge base` it looks for official documentation, product roadmap information if shareable, and policy or process documentation.